Intercom chose Claude for its AI agent Fin after analyzing millions of real customer conversations, according to Anthropic's Intercom case study. Three factors decided it. The first was superior performance, with Claude consistently outperforming other models in Intercom's evaluations. The second was enterprise-grade reliability at global scale while Fin handles millions of support queries daily. The third was the strategic partnership with Anthropic. "We switched to Anthropic because its Claude models are the best at providing high-quality answers to our customers at scale," said Fergal Reid, Intercom's VP of AI.